**`/v1/organizations/`: shared endpoints and Enterprise-only endpoints**

`/v1/organizations/` is the path under which all Admin API endpoints live, at `https://api.anthropic.com/v1/organizations/`. Claude Enterprise (claude.ai) user management uses this path and is not a separate API. Its member and invite endpoints are the very ones that Claude Console organizations call. Its group and custom-role endpoints are also part of the Admin API, but they exist only for Claude Enterprise organizations. The two organization types authenticate with different Admin API keys, and each can reach a different subset of the endpoints.